Approved channels only, no direct messages, and no connected tools that hold protected health information (PHI): these three restrictions keep PHI out of Claude's reach in a healthcare organization's Slack workspace. Legal and compliance teams should look over the arrangement before anyone switches Claude on, since Anthropic offers these steps as configuration guidance rather than legal advice. The app they apply to is Claude Tag, which works in Slack channels.